Staff at a marketing agency notice that their new Cowork tasks no longer begin in the mode that approves steps by itself. The team lead suspects an admin change but has no record of one, so she asks the platform engineer.

The engineer looks in the Compliance API feed, `GET /v1/compliance/activities`, for a `ClaudeOrganizationSettingsUpdated` activity whose `updates` array includes the type `cowork_auto_mode_by_default_enabled`. That type logs changes to the organization setting "Start new tasks in 'Automatically approve' mode".

Reading the values takes care, because the setting is asymmetric. When it is off, new tasks do not start in Automatically approve mode by default. When it is on, or has never been set, Anthropic's default applies, so `true` does not by itself force the mode. A `current_value` of `false` would explain what the staff are seeing. Both `current_value` and `previous_value` are optional and nullable.